**What do I need to write to create a skill for my weekly deck in Claude?**

You describe your process in a conversation, and Claude writes the skill, a saved set of instructions for one kind of work. Cover four points: where the notes or numbers come from, which kind of artifact you want (a deck, doc, or other work Claude builds beside the chat), who will read it, and what you would check before sending it. For example:

"Make a skill for my Monday status deck. Pull last week's updates from [the tool], make a five-slide Claude Slides deck for the team leads, and check each number against its source before you finish."

Replace [the tool] with the connected tool that holds your updates.